A status line and a spoken holding phrase are two application-side ways to fill a silent gap in a streamed Claude API response. The status line names the tool currently in use. The holding phrase is the counterpart for a voice product: a short spoken remark played when a tool call starts. Both cover the same gap that the `display` field on the thinking configuration addresses from the API side.